**Worked example: a reporting session with the Eulerian Marketing Platform MCP**

An analyst has added the Eulerian Marketing Platform MCP to Claude. This integration from the Claude marketplace links Claude to an Eulerian Technologies account. The analyst wants a recurring view of traffic and conversions, and each step below uses a capability that the marketplace listing describes.

1. **Learn how the report is queried.** The analyst asks, "How do I query a flat aggregate report?" The integration accepts natural-language questions against Eulerian's official documentation, for guidance on report queries and on platform usage. Its tool list includes `ask_documentation_account` and `how_to_query_flat_aggregate_batch_reporting`.

2. **Run the report.** Next comes a request for the flat aggregate report itself. Claude can query batch data and real-time data across any dimension or metric. The batch reporting tools in the listing are `flat_aggregate_batch_reporting`, `dimensions_batch_reporting`, `kinds_batch_reporting` and `mcp_analytics_batch_reporting`.

3. **Look at data-mining exports.** The analyst then asks Claude to explore the exports, which include sales, shopping carts, outbound clicks and search engine data. Tools with matching names are `mcp_analytics_datamining_sales`, `mcp_analytics_datamining_shopping_carts`, `mcp_analytics_datamining_outbound_clicks` and `mcp_analytics_datamining_internal_searchengine_request`.

4. **Ask for insights.** Claude can generate AI-powered insights from the account's traffic and conversion data, so the analyst asks what stands out.

5. **Make it recurring.** The last request is to schedule an automated report, which the listing names among the analytics and reporting capabilities. The tool list contains `mcp_analytics_autoreport`, and it also carries `getallowedwebsite_account` and `eulerian_tool_invoke`.